After hearing that his employer is testing software that drafts analyses on its own, a market researcher asks his manager bluntly whether his job is being phased out. The manager looks for how another company has described the effect on its people.

In a Q&A with Anthropic, Thomson Reuters CTO Joel Hron discussed Cowork, the Anthropic product that gives Claude access to local files to complete tasks autonomously. Hron framed it less as a replacement and more as a shift in where humans spend judgment. Describing teams that start from a reviewable draft instead of stitching spreadsheets and comments together by hand, he said, "The human role does not disappear. It moves up the stack." He also said, "The human role becomes validation, refinement, and decision-making. Not repetitive rework." This is Hron's view, drawn from Thomson Reuters' pilot.